# Design note: one `tool_choice` value for a cached support conversation

**Context.** Our Go service holds long support conversations with Claude Opus 5 over the Messages API, with prompt caching on. The Go SDK spells the `tool_choice` parameter `ToolChoice`, as C# does, while Java and PHP use `toolChoice`. An early draft picked a different value for each turn.

**Options.** The parameter offers four types. Under `auto`, the model judges whether a tool is needed. Under `any`, some tool must be called and the model selects it. The `tool` type requires the one tool we name, and `none` blocks tool calls.

**Why `any` does not suit every turn.** With `{"type": "any"}`, Claude Opus 5 is not allowed to answer without calling a tool, and many support turns need only a sentence. With `{"type": "auto"}`, it can call any tool we supplied or just reply.

**Why we avoid alternating.** Each time `tool_choice` differs from the previous request, the cached messages are invalidated. The system prompt and tool definitions survive in the cache, but the message history is the part that grows in our conversations.

**Decision.** `ToolChoice` stays at `auto` throughout. The two needs behind the per-turn switching are met in other ways:

- Ticket updates need arguments that fit our tool schema. Strict tool use covers that, through `strict: true` on the tool definitions.
- The closing summary needs a fixed JSON shape. Structured outputs cover that.

**Upgrade path.** Claude Opus 5.5 and Claude Opus 5.6 return a 400 error for `any` and `tool`. Staying on `auto` means a move to either model needs no change to this parameter.